`defer_loading`, `tool_addition` and `tool_removal` together determine whether a tool declared in `tools` is offered to Claude at a given point, under the Messages API's beta mid-conversation tool changes. A declared tool is offered from the start by default. Declaring it with `defer_loading: true` holds it back until a `tool_addition` block surfaces it. A `tool_removal` block takes it away, and a later `tool_addition` brings it back. The two blocks go in `role: "system"` messages, apply from their position in the conversation onward, and need a beta header and a supported model such as `claude-opus-5-6`.